Explaining why two reconciled records disagree means finding the transaction or posting where the mismatch, called a break, began. One method is to follow the audit trail from the break row to the originating entry on both sides, then say what is different and for what reason. The Fund Admin plugin in the Claude plugin marketplace provides this as its break-trace skill.